**When to use output quality guidelines**

Output quality guidelines, the list of qualities a response should have, belong in almost every prompt written for Claude. The Claude Academy course Building with the Claude API describes them as a safety net for getting consistent, useful results. They cover matters such as length, format, required elements and tone. Step-by-step instructions differ in this respect, since the course recommends adding those for complex problems.